`state.comments` is the array where the code map template of the playground skill (Anthropic's Playground plugin) keeps comments users leave on diagram nodes. Each entry records its component context: `id` from `Date.now()`, `target` as the node id, `targetLabel` as the node label, `targetFile` as the node subtitle, which is the file path, and `text` as the user's input.

```javascript
state.comments.push({
  id: Date.now(),
  target: node.id,
  targetLabel: node.label,
  targetFile: node.subtitle,
  text: userInput
});
```